Encrypting a bucket and letting Anthropic into it are separate jobs handled by separate resources. An encryption key covers the first and roles cover the second, and the customer creates both, plus the bucket itself, in the customer's own cloud account. This set of bucket, key, and roles is what customer-owned storage calls for on Amazon S3 in the Enterprise Frontier Safeguards (EFS) beta.